**Holding keys and choosing a position while scrolling**

To keep "shift", "ctrl" or "ctrl+shift" pressed while the screen scrolls, a computer toolset call in the Claude beta Messages API puts the key combination in `text`. To pick the spot where scrolling happens, it supplies `coordinate` as a two-number array, measured in pixels from the left edge (x) and from the top edge (y).

```
coordinate: optional array of number or null   (minItems: 2, maxItems: 2)
text: optional string or null
```

Both are the optional, nullable fields of `BetaComputerScrollInput`, the input of the `scroll` action.